**Taking away tenant admin access while keeping the account**

In Claude for Government, a person's tenant-level access can be withdrawn while their account and organization role stay intact. What they lose, right away, is entry to the tenant admin portal. Emailed sign-in links stop being available to them too, except when the person is the Primary Owner of an organization. To do this, a tenant administrator clicks **Remove** beside the person's name on the Admins page.